# How to prepare a host for the scheduled repository reviewer

`scheduled_review.py` is the companion script of the Claude Cookbook recipe for a scheduled repository reviewer (published August 26, 2026), a read-only review agent built with the Python Claude Agent SDK. These steps prepare a persistent host before the script goes on cron. Run all of them as the user that will own the cron job.

**1. Build the service directory.** This is the directory that the script runs from. It needs its own virtual environment, because a `%pip install` in a notebook reaches only that notebook's environment and cron runs whichever interpreter the command names.

```bash
sudo mkdir -p /srv/reviewer && sudo chown $USER /srv/reviewer && cd /srv/reviewer
python3 -m venv .venv
.venv/bin/pip install "claude-agent-sdk>=0.2.140"
cp /path/to/scheduled_review.py .
```

Check that `python3` is 3.11 or later. Anything older fails at the script's first import.

**2. Create the environment file, locked before it holds a secret.**

```bash
touch /srv/reviewer/reviewer.env && chmod 600 /srv/reviewer/reviewer.env
```

**3. Fill it in.** Cron starts with almost no environment and a minimal `PATH`, so the job sources this file:

```bash
export PATH=/usr/local/bin:$PATH
export ANTHROPIC_API_KEY=your_key_here
```

Each line needs `export`. A bare `KEY=value` assignment stays a shell variable, and the Python process never inherits it. The key belongs here and not in the crontab line, which anyone able to list the crontab can read.

**4. Run one review by hand.**

```bash
cd /srv/reviewer && . ./reviewer.env && .venv/bin/python scheduled_review.py /path/to/your/repo
```

This run is cold, meaning that it has no earlier session to resume. It prints `REVIEW-RUN-COMPLETE: cold` and creates the `.last_review_session` file and the session transcript that scheduled runs resume. The transcript lives under the home of the user who ran the command, so install the crontab entry as that same user.